Whether your organization can accept Anthropic's standard Business Associate Agreement (BAA) or needs negotiated terms shapes how you obtain HIPAA-ready Claude API access. Negotiated terms go through your account team. The standard agreement can be executed by eligible organizations on their own, inside the Claude Console. Either route leads to the same named arrangement, HIPAA readiness, which lets the organization process protected health information (PHI) with supported API features.